**`resumption` on the token counting endpoint**

The `resumption` parameter, which enables the Resumable Messages beta (`resumption-2026-10-08`) and carries the token for continuing a paused turn, is accepted by Claude's token counting endpoint.

```json
"resumption": { "type": "enabled", "token": "Er0BCkYIBxgC..." }
```

The count that comes back includes the incomplete block from the pause. Counting doesn't use up the resumption token, which remains usable for resuming the turn afterward.